A freelance video producer has a table of prospects ready and is stuck on the writing. He wants several emails to send in order, and he wants them to sound like him.

In the Meerko plugin on the Claude marketplace, the component for this is write-sequence. According to Meerko's listing, write-sequence drafts a 3-step email sequence for a table, in the user's voice. The draft therefore has three steps, is made for a table, and is written to sound like the producer himself. It uses the Meerko MCP server, as do find-leads, first-customers, pipeline and triage-replies, the plugin's other components. Meerko, which its listing describes as "the open-source outbound engine", sends email sequences from the user's own Gmail or Outlook, and by default every email waits for the user's approval.